**Keeping conversations alive across bot restarts**

After a restart, the Slack data analyst bot from the Claude Cookbook ignores replies in older threads, because it handles a reply only when it knows which Claude Managed Agents session belongs to that thread. The Python recipe holds this thread-to-session mapping in a plain dictionary. To make conversations outlast a restart, save that mapping to a database; the structure to persist is `thread_sessions`, which the reply handler checks here.

```python
if not thread_ts or event.get("bot_id") or thread_ts not in thread_sessions:
    return
```